**Turning Claude Code's agent view off for a single session**

Agent view in Claude Code can be disabled for just one session without editing any settings file. Off always wins between the two controls: a `disableAgentView` value of `false` in settings does not restore agent view in a session where the variable disabled it, and the variable cannot re-enable what `"disableAgentView": true` shut off. The variable to use is `CLAUDE_CODE_DISABLE_AGENT_VIEW`.